Planning the day a rewritten order system goes live, an operations lead hopes to compare old and new responses on real traffic, fall back automatically on trouble, and approve steps while away from a desk. The live progress pane of the Code Modernization plugin for Claude Code offers neither capability. Its README, in the repository anthropics/claude-plugins-official, says two features are not built: the cut-over console, described as a "live legacy-versus-modern traffic diff with automatic fallback", and approvals from a phone. The stated reason is that both need an environment the repository cannot test. What the early-access pane does provide for approval is the sign-off dialog, opened with `/modernize-sign [name, role]` or the **sign the brief** button.